Global Premier is the name of the top tier of the Claude Partner Network, the network of firms that partner with Anthropic. The tier requires 1,000 certified practitioners. Bain & Company is one firm that joined at this level: its status as a Global Premier partner was announced on August 25, 2026, along with a global partnership with Anthropic.